To inspect one execution thread of a Managed Agents session from a shell, set `SESSION_ID`, `THREAD_ID` and `ANTHROPIC_API_KEY`, then run this command against the Claude API:

```bash
curl https://api.anthropic.com/v1/sessions/$SESSION_ID/threads/$THREAD_ID \
    -H 'anthropic-version: 2026-10-21' \
    -H 'anthropic-beta: managed-agents-2026-04-01' \
    -H "Authorization: Bearer $ANTHROPIC_API_KEY"
```

A successful call answers with status 200 and a `BetaManagedAgentsSessionThread` object in JSON. The beta operation behind this command is Get Session Thread.